`client.beta.organization.claude_tag.bundles.domains.create` in the Python SDK, given `action={"type": "block"}`, adds a block entry to a Claude Tag Bundle. The entry refuses Claude's requests to a host that it could otherwise reach, and by default it matches every port, method, and path. This call belongs to the Claude Tag API, which is in beta and available to Claude Enterprise organizations only.

```python
client = anthropic.Anthropic()

domain = client.beta.organization.claude_tag.bundles.domains.create(
    "capp_011CZkZjLP1cWxj5EtMmdgbq",
    match={"hosts": ["uploads.example.com"]},
    action={"type": "block"},
)

print(domain.id)
```